Usage for a premium tier of a bird-identification app is supposed to land on a separate Claude API key. The Go backend swaps keys per call with `option.WithHeader("X-Api-Key", otherKey)`, and a Python script does the same through `extra_headers`. After upgrading to the SDKs for API version `2026-10-21`, captured requests show two keys.

The client's own key now goes out in `Authorization`, so setting `X-Api-Key` on a request adds a second key without replacing the first. This holds for the Python, TypeScript, Go, and PHP SDKs. The Claude API expects one credential for each request.

Go has an option for the swap:

```go
client.Messages.New(ctx, params, option.WithAPIKey(otherKey))
```

Python overrides the header that carries the key:

```python
extra_headers={"Authorization": f"Bearer {other_key}"}
```